**How to Read and Approve an inbox-manager Digest**

These steps are for a business owner using the inbox-manager skill in Anthropic's Small Business plugin. The digest is the skill's summary of the mail that came in.

1. **Read from the top.** The layout has seven parts in a set order. A one-line headline says how much arrived and how much needs you. Needs you, Drafted and waiting, Handed off, Covered by someone else and Handled follow, and the approval prompt comes last.

2. **Look below the digest for full drafts.** The text of the replies is kept out of the digest so that it stays skimmable. Every draft appears in full underneath, ordered as in the drafted list, so you can check any of them before you approve.

3. **Copy a single reply if that is all you want.** In the artifact rendering, each draft body is a copy block built from the style guide's copy-button component. You can send one reply by hand without approving the batch.

4. **Answer the approval prompt.** If you say "send all," the skill has Claude send all the drafts and report what went out. If you choose to review, the drafts come one at a time with the original email placed above each, so you can see what the reply responds to.

Until you answer, the skill tells Claude not to send anything. Drafts are written automatically because that saves you the hour. Sending waits for you because each reply goes out under your name and becomes a commitment you will be held to.